# Glossary: Names You Meet When Wiring Up Managed Agents Memory

These terms belong to memory stores, a public beta feature of Claude Managed Agents. A memory store is a workspace-scoped collection of small text documents, called memories, that persists across sessions.

**`memory_store` resource.** The entry in a session's `resources[]` array that attaches one store. It has four fields, defined next. A single session holds at most 8 such entries. Several are useful when slices of memory differ in owner or lifecycle, such as a shared reference store beside a per-user store, or one store per end-user, team or project under one agent config.

**`type`.** Required. The value is `"memory_store"`.

**`memory_store_id`.** Required. The ID of the store, which begins with `memstore_`.

**`access`.** Optional. It is either `"read_write"`, which applies when the field is omitted, or `"read_only"`. A shared reference store would typically take the second and a per-user store the first.

**`instructions`.** Optional text of 4,096 characters at most. It gives guidance about the store for this session only, on top of the `name` and `description` that the store already has. Asking the agent to consult the store before each task is a typical use.

**`memory_path_conflict_error`.** The `409` error that `client.beta.memory_stores.memories.create` (Python SDK) returns when the requested `path` already holds a memory.

**`conflicting_memory_id`.** The value in that error which identifies the memory occupying the path.

**`EnvironmentWorker`.** The SDK worker (Python, TypeScript, Go) on a `self_hosted` environment. It downloads attached stores to `/mnt/memory/<store-name>/` and reconciles them with the store on an interval. Its counterpart, the `ant` CLI worker, mounts no stores. Memory stores are unavailable on self-hosted environments on Claude Platform on AWS or Claude Models on Google Cloud (Anthropic managed).